The `x-should-retry` header with the value `false` does not cancel the stored-upload checks in the Claude Platform Plugins API. Its meaning is narrow: do not repeat the request without a check. The check for Create a plugin (send the create again and read the response) and the check for Create a version (compare the plugin's versions with the `latest_version_id` recorded earlier) both still apply. A separate rule covers a second `registration_pending` response, where `false` means stop and contact support with the `request_id`.